**`quickdesign meta radar` and `--compute`**

`quickdesign meta radar` grades a user's Meta ad creatives in the QuickDesign CLI, showing which ads to kill and which to scale. The `--compute` flag re-syncs the data before grading. According to the QuickDesign skill, `radar --compute` should be run once when report or radar numbers look stale, followed by a re-read. It should not be repeated in a loop, since each run hits the Meta API hard and takes about 30–90 seconds.

```bash
quickdesign meta radar --account act_X --human
quickdesign meta radar --account act_X --compute --human
```